Omar tests a question-answering bot for a museum by checking whether each reply matches his reference text word for word. Nearly everything fails, including answers that are plainly right but phrased differently or a little longer.

Grading on substance solves this, and the end-to-end evaluation in the Claude Cookbook guide "Retrieval augmented generation" (July 2, 2024) shows it at work. There a judge model, Claude 3.5 Sonnet in the recorded run, compared each generated answer with a reference answer. It marked an answer correct when the substance matched, even with different wording or extra detail that contradicted nothing. It marked an answer incorrect when critical information was omitted or a substantively different step was given. One answer about Amazon Bedrock setup failed, for example, because it left out installing and configuring the AWS CLI. Omar can replace his string comparison with a judge applying those criteria.